Both `audience` and `claims` are exact-string matchers in the `match` block of a Claude Platform Workload Identity Federation rule. `audience` looks at the JWT `aud` claim, which must contain the configured string; when `aud` is an array, a single element that matches exactly satisfies it. `claims` is a map in which every key names a top-level JWT claim and every value is the string that claim must equal. An entry with key `ref` and value `refs/heads/main` passes only if the token's `ref` claim is precisely `refs/heads/main`.